**The task finished, but the session kept running**

A developer at a podcast hosting service asked Claude Sonnet 5.5 to rename a configuration option. The logs show the rename completed early. The agent then reviewed its own work, launched helpers and fixed two nearby issues. His harness, the program that runs the agent, was set to `xhigh` effort.

Effort is the Claude API setting for how much the model thinks, and at `xhigh` and `max` Claude Sonnet 5.5 is especially thorough. Once a task is complete, it can begin its own rounds of review and verification, sometimes using subagents when the harness provides them. It can also make related fixes that it spotted along the way. All of this consumes additional time and tokens.

A rename is routine work, so he should run it at `high` effort or below, where this behavior is rare.